**Q: Claude Code ran `sed -i` over some files that match my rule's `paths`, and it ignored my conventions. I thought any change to a matching file pulls the rule in?**

That assumption doesn't hold for shell edits. When Claude changes a matching file with a shell command such as `sed -i`, the path-scoped rule (a `.claude/rules/` file with a `paths` field) doesn't load. It loads when Claude uses the Read, Write, or Edit tool on a matching file, or views one with a Bash command that counts as a read, like `cat` on a single file.

If the instructions need to cover shell-made changes as well, put them in a rule that loads when a session starts. In your project's `.claude/rules/` directory, a rule without a `paths` field is loaded at launch.